**Finding a record of Claude Desktop's SSH connections**

When you need a record of the SSH connections that Claude Desktop made, start in the **Help > Troubleshooting** menu. The item's name follows your operating system: Linux users select **Show Logs in File Manager**, Windows users select **Show Logs in File Explorer**, and macOS users select **Show Logs in Finder**. A zip file of logs lands in Downloads, and the file that records SSH connections is `ssh.log`. Names and other environment details can appear in the logs, so read them before sharing.